**Q: "URL rejected", "Private or internal IP", "Transport error": how do these differ in the Inference hooks connection test?**

All three are **Test connection** results in Claude Enterprise Inference hooks that point at the address of your AI security server or the network path to it.

- **URL rejected:** the URL failed a structural check. Use an `https://` URL on port 443.
- **Private or internal IP:** the host written in the URL is a private or internal IP address, an IPv6 address, or `localhost`. Switch to a publicly routable host.
- **Transport error:** DNS resolution, the TLS handshake, or the connection failed.

One case lands where you might not expect it: a hostname that resolves to a private address is reported as "Transport error".